`null` is not an off value for `workflows` on the `multiagent_20261001` type in Claude Managed Agents (beta). The `workflows` setting controls dynamic workflows, which let an agent start workflow runs for work with many pieces. Sent while creating the agent or while switching it to this type, `null` leaves them enabled. Sent in an update, it enables them. The first line below means on and the second means off:

```
workflows: null
workflows: {"type": "disabled"}
```